**Where the login went on a Mac reached over SSH**

Lena administers a Mac build machine for an iOS team and connects to it only over SSH. After signing in to Claude Code there, she looks in the Keychain for the saved login and finds nothing.

The storage location for the claude.ai OAuth token from `claude auth login` depends on the platform. Claude Code uses the OS keychain on macOS and the file `~/.claude/.credentials.json` on Linux and Windows. One macOS exception explains Lena's case: when the Keychain can't be written, Claude Code saves the token in `~/.claude/.credentials.json` on the Mac as well. This is typical in an SSH session, where the login Keychain stays locked.

The location matters when she scripts tests of a self-hosted environment (public beta on Team and Enterprise plans), because the Owner's access token for creating test environments is read from wherever Claude Code stored it.